Who may publish skills, which data a given workflow may reach, and who owns the results are three questions that a firm deploying Claude has to answer through governance. Skills here are a team's methods, written down so that its members can run them. The effort is not a one-time setup, since it lasts as long as the program does. Anthropic states this requirement in its guide "The AI Investment Firm".